The Claap plugin for Claude handles questions about what happened on a call by supplying Claap's AI summary of that call. Claude reads the summary, not the whole transcript. The example request in Claap's Claude marketplace listing is "Summarise yesterday's demo with Contoso and list the next steps." Claap is the sales tool that records the calls in the first place.